**The `voyageai` package, the TypeScript client and the Atlas Embedding and Reranking API**

The `voyageai` Python package is an official client for obtaining embeddings from Voyage AI by MongoDB. It is one of three routes. Voyage AI also has an official TypeScript client, and an application can send HTTP requests directly to the Atlas Embedding and Reranking API. An embedding is a numerical representation of text that lets you measure semantic similarity. These routes matter to Claude Platform developers because Anthropic has no embedding model of its own, and Voyage AI is one provider to assess.